Totals, top performers, who needs attention and coverage gaps are the four things a partner manager sees in a one-screen pulse offered by the EULER for Partner Managers plugin for Claude. The pulse spans a customer's entire partner portfolio and is generated using EULER MCP tools. Within the plugin, the skill responsible for it is `portfolio-pulse`.